Email addresses identify most of the people in an organization's Claude Code usage data, because OAuth is the most common way to authenticate. Anyone authenticating with an API key is identified by the key's name. The Claude Code Analytics API expresses this split in its `actor` field: read `email_address` from a `user_actor` for OAuth users, and read `api_key_name` from an `api_actor` for API key users.